**Q: I tried `page=2` on the Claude API's spend limit increase requests list, since most APIs I've used number their pages. Is that how it works here?**

No, `page` isn't a page number. The List Spend Limit Increase Requests endpoint (`GET /v1/organizations/spend_limit_increase_requests`) uses cursor pagination. The optional `page` query parameter expects an opaque string, meaning a value you copy without interpreting, taken from the `next_page` field of an earlier response. Leave `page` out on the first call, then pass the cursor you received:

```bash
curl -G https://api.anthropic.com/v1/organizations/spend_limit_increase_requests \
    --data-urlencode "page=$NEXT_PAGE" \
    -H 'anthropic-version: 2026-10-21' \
    -H "Authorization: Bearer $ANTHROPIC_API_KEY"
```

Here `$NEXT_PAGE` holds the previous response's `next_page` string. That field can also be null, in which case there is no cursor to pass.